**Same-name connectors at several levels**

A connector name in Claude for Government can be added at more than one level: tenant, organization, or directory group. (A connector links Claude to an external service's Model Context Protocol server.) When that happens, each member receives only the entry from the most specific level that applies to them. The winning entry replaces the others as a whole, including its address, authentication, products, and tool policy.